**Server-side fallback is on and the category wasn't one of the two excluded ones, but my user still saw a refusal. How?**

Server-side fallback, where the Claude API retries a declined request on another model, always skips `general_harms` and `reasoning_extraction`. Other categories can end in a refusal too, in cases such as these:

1. Anthropic can exclude additional categories for a specific model.
2. With `fallbacks: "default"`, a category that isn't excluded can still lack a recommended model. The request then stays refused.
3. The fallback model has its own safeguards and can decline the request as well.

Check which model you called and whether you used `fallbacks: "default"`. Your application needs a path for a final refusal even with fallback enabled.